**Using an OAuth token instead of an API key in GitHub Actions**

A workflow that runs Claude Code does not have to authenticate with an API key, because an OAuth token can take its place. The line `anthropic_api_key: ${{ secrets.ANTHROPIC_API_KEY }}` is swapped for the token input shown here:

```yaml
- name: Run Claude Code with OAuth token
  uses: anthropics/claude-code-base-action@beta
  with:
    prompt: "Update dependencies"
    claude_args: '--allowedTools "Bash(git:*),Read,Glob,Grep"'
    claude_code_oauth_token: ${{ secrets.CLAUDE_CODE_OAUTH_TOKEN }}
```

Either credential is accepted by the Claude Code Base Action, through `anthropic_api_key` or `claude_code_oauth_token` respectively.